**Q: If I tell Claude Fable 5.1 not to draft its answer while thinking, what is it supposed to use the thinking for? And which requests does that apply to?**

Anthropic's long-output note, meant for `xhigh` or `max` effort and appended to the end of the user message, answers both. It targets multi-section documents, large tables or datasets, and complete code files. It redirects reasoning toward understanding the request, checking inputs, and settling structure and hard decisions. Its stated rationale is that composing the whole output once as reasoning and once as the reply doubles the turn's length without improving the result. The second paragraph reads:

```text
Instead, when the person has asked for a long or effort-intensive deliverable such as a multi-section document, a large table or dataset, or a complete code file, spend extra effort on understanding the request, checking the inputs the answer depends on, settling the structure and other difficult decisions, and otherwise using the reasoning space to reason and the output space to write an output. Usually it is not needed to draft an output multiple times.
```